# Questions and answers on the voice of the discernment nudge

*What is the nudge?*
It is a short list of follow-up questions that the `discernment-nudge` skill, published in Anthropic's anthropics/skills repository, has Claude place at the end of certain answers a user may act on.

*In whose voice are the questions written?*
They are written in the user's voice. Each is phrased so that the user could ask it of Claude verbatim: first person, conversational and in question form.

*How long can a prompt be?*
The skill sets a limit of about 120 characters, so that each prompt reads at a glance.

*What does that sound like?*
The skill gives one sample for each type of prompt. Missing context is illustrated by "I didn't mention my state — does the security-deposit rule change by jurisdiction?" For a fact or figure it offers "How do these CPL estimates compare to benchmarks in my specific vertical?" A reasoning step is covered by "Walk me through why you prioritized webinars over content — what assumptions does that rest on?"

*Does an answer to "what's your read?" get such questions?*
It does not. When a user asks for Claude's opinion or take, the skill says to skip the nudge even if the answer contains data. It regards the reply as perspective and not as authoritative claims, and considers a call to "verify" it a category error, because takes get weighed and are not fact-checked.

*May Claude sign off after the questions?*
The skill forbids it, stating "The nudge is the closer." A line such as "let me know if you'd like me to dig into any of these" is left out.